A new estimator at a fabrication shop has a request due Friday, and nobody has recorded what an hour of shop labor costs. He wonders whether the assistant can fill in something reasonable so that he gets a total.

The quote-build skill in Anthropic's Claude for Manufacturing plugin rules that out. Where a required rate such as labor or burden is not supplied, it tells Claude to build the cost up to that point, name exactly which rate is missing, and list the lines that the rate blocks. Its wording on guessing is "Never substitute a plausible one."

While a required rate is unset, no job-quantity total and no unit price for the job may appear. That holds for figures drawn from standard cost, from price history or as a ballpark. The estimator receives a partial buildup and is told that the quote completes as soon as the missing rates are set.